An administrator going through **Settings** to disable features that store data under Anthropic's key will be able to switch off only some of them. On Claude Platform, such features keep working after customer-managed encryption keys (CMEK) are set up. One that can't be disabled by any setting collects the comments and ratings members opt to send through the **Feedback** option. It is called Claude Console feedback.